# Troubleshooting: a score moved and the change may not be the cause

This entry applies to hill-climbing a Claude-powered app on a fixed eval, where each round's candidate change is kept or reverted based on its score.

**Symptom:** A candidate beats the baseline by three points, but the baseline was measured days ago.

**Check the fingerprint.** The baseline should carry a record of its environment: repo commit, lockfile hash, local patches or stubs, disabled tools and model id. Compare it with the current environment, a check that belongs before every round's run. Any difference calls for a new baseline, since the two scores no longer measure comparable setups.

**Run a control.** A gap in time, or an environment change, makes the old number unreliable, because unchanged code often scores a few points differently from one measurement day to another. Score a no-change control (the app without the candidate change) next to the candidate, and base the keep decision on the control's score.

**Look for a stochastic build.** Some apps have a build step with random variation, such as a generated artifact, between the thing being changed and the score. Here the control has to repeat the build. Re-running just the scorer is not enough.

**Symptom:** Changes are kept and reverted with no apparent pattern.

**Compare the gate with the noise.** The control re-run has a useful by-product at no added cost: an estimate of the same-environment flip rate, meaning how often case outcomes change when nothing else did. That rate marks a noise floor. A keep gate, the threshold a change must clear to stay, should not sit inside it. If the gate is smaller than the movement seen between identical runs, resize it so that it lies outside the floor.